**Does Claude ask before it looks at my other conversations?**

*I'm new to Claude Desktop, which my company runs on third-party (3P) inference. Claude mentioned something from a chat I had last week. I assumed each conversation was sealed off?*

They aren't sealed off. In Claude Desktop on 3P, Claude can read your other chats and tasks on the device, and it doesn't ask first. Whatever it reads joins the current conversation, so that content goes to your organization's inference provider.

Claude has two ways in: a search of your sessions and a list of tasks. Neither one reaches Code sessions. Versions before Claude Desktop 19.56994.0 have no search, and Claude there has only the list of tasks.